A bakery supply seller sets up a short sale on a group of baking pans. Two slips worry him: a sale described as starting on the wrong day of the week, and one pan in the group ending up priced below the lowest amount he allows.

The pricing-promotions skill for the merchant agent in Anthropic's anthropics/commerce-agents repository has an instruction for each, under promotions and date-bound moves. Claude is told to take weekday names from the returned dates and, when unsure, to give the dates alone with no weekday attached. It is also told to point out in the reply any included item that the promotion would sell under its floor, the lowest allowed price for that listing. If one pan would fall under its floor at the sale's depth, the seller should read about it in the reply.